On his own Mac, Dmitri saved a script that prints the lab's remaining budget in a folder his user account owns. He pointed Claude Desktop on third-party (3P) at it, and no text appeared above the message box.

The status line, available in Claude Desktop 4.4212.0 or later through the `sessionStatusLine` key, runs its program only from a location that users can't change. On macOS and Linux, root must own the file and every parent folder, group and others must have no write access, and the path can't be under `/home`, `/net`, or `/Volumes`. On Windows, the file must be under `Program Files` or `Program Files (x86)` on the drive where Windows is installed. Dmitri moves the script to a root-owned path such as `/opt/example/bin/status-line` and checks the owner and permissions of each parent folder as well as the file.